An alert fires at a logistics-quoting company: a small object appeared in its Claude storage bucket under `verify/` and was then deleted. The on-call developer did not create it.

This matches the checks that Anthropic runs on an Enterprise Frontier Safeguards (EFS) customer-held Amazon S3 bucket. "Test setup" in the Claude Console, and later checks, use the verify role, `anthropic-efs-${RoleDigest}-verify`, where RoleDigest is the stack's 20-character naming value. The role writes, reads and deletes test objects and their versions only under `verify/` and `safeguards-data/verify/`:

```yaml
Action: ["s3:PutObject", "s3:GetObject", "s3:GetObjectVersion", "s3:DeleteObject", "s3:DeleteObjectVersion"]
```

It also reads the bucket configuration, and it may read the inventory report manifests, `manifest.json` and `manifest.checksum`, under `inventory/` and `safeguards-data/inventory/`. The developer can tune the alert for those test folders. The checks also try the roles, and some tries are meant to be refused, so some denied requests are expected.